**My container will fetch its own Idira SWA token for the Claude API. What do I mount, and is it different on our VMs?**

A token provider (the function that fetches the JWT-SVID identity token for Workload Identity Federation) has to reach the Secure Workload Access (SWA) Agent's socket. In Kubernetes, use a `hostPath` volume to mount `/tmp/swa-agent/public` at the same path in your application container. Then point the SPIFFE client library at the socket:

```bash
export SPIFFE_ENDPOINT_SOCKET="unix:///tmp/swa-agent/public/api.sock"
```

VMs and bare-metal hosts use a different path:

```bash
export SPIFFE_ENDPOINT_SOCKET="unix:///run/swa-agent/api.sock"
```

Limit which processes can reach that socket. Any process that can fetch your workload's JWT-SVID can call the Claude API as your workload.